An M&A associate opens a filled-in template and sees big orange rectangles with the company's figures typed inside them. The numbers are right, but the slide looks like a draft.

The pitch-deck skill in the Pitch Agent plugin of Anthropic's financial-services repository names this Anti-Pattern 1: populating data into placeholder boxes. A template has colored instruction boxes, yellow, orange or similar, holding guidance text. The failure is replacing that guidance with real data while keeping the colored box.

It is wrong because the colored box is itself the placeholder and only says what content goes there. The output should be formatted differently, typically as dark text on a white or light background or as properly styled shapes. The skill's recognition test fits the associate's slide: large colored rectangles filled with data text mean the placeholder format was copied instead of replaced.